Checking whether a Confluent agent skill follows the Agent Skills spec at agentskills.io, the Confluent conventions written in CLAUDE.md, the pull request (PR) template gates and the evals-as-contract rule is a task with a dedicated skill for Claude. The review applies to skills in the same repository as the reviewer. The Streaming Skills Plugin includes it as `confluent-skill-reviewer`.